**Two possible results when an MCP client gets a prompt**

A successful reply to `prompts/get` does not always contain the prompt. In Model Context Protocol (MCP) version 2026-07-28, the server may instead signal that it needs more input before it can complete the request, and it does so with an `InputRequiredResult`. Otherwise the `result` field holds a `GetPromptResult`. Either form arrives in the same JSON-RPC envelope, with `jsonrpc: "2.0"` and an `id`, which the schema names `GetPromptResultResponse`.

```ts
interface GetPromptResultResponse {
  jsonrpc: "2.0";
  id: RequestId;
  result: InputRequiredResult | GetPromptResult;
}
```